A vendor of school-cafeteria ordering software lets each district choose where its AI calls are sent. The setup wizard needs a dropdown, and the developer has been guessing at which providers to list for the allergen-tag extraction step that uses Claude Haiku 5.5.

Seven entries are correct, each with its model ID:

| Platform | Model ID |
| :-- | :-- |
| Claude API | `claude-haiku-5-5` |
| Claude Platform on AWS | `claude-haiku-5-5` |
| Microsoft Foundry | `claude-haiku-5-5` |
| Claude Models on Google Cloud (Google managed) | `claude-haiku-5-5` |
| Claude Models on Google Cloud (Anthropic managed) | `claude-haiku-5-5` |
| Amazon Bedrock | `anthropic.claude-haiku-5-5` |
| Amazon Bedrock (bedrock-runtime) | `global.anthropic.claude-haiku-5-5` |

Google Cloud takes two rows because Claude Haiku 5.5 is offered in both a Google managed and an Anthropic managed version. Five platforms share the plain ID, while the two Bedrock rows carry prefixes, so the wizard should store an ID with each choice.